How does Anthropic know which Okta workload is presenting a token under Claude API Workload Identity Federation? For a service app that uses the `client_credentials` grant, the answer is the token's subject. Okta writes the application's Client ID there, so an app whose ID is `0oa1b2c3d4e5f6g7h8i9` receives tokens with that string as `sub`. Copying that Client ID into the Anthropic federation rule lets the rule recognize the workload. The field that takes it is `subject_prefix`, inside the rule's `match` block.